**Chat, Cowork, and Code in the Claude desktop app**

The Claude desktop app contains Chat, Cowork, and Code, and they suit different kinds of tasks. Work in the app comes in three shapes: working turn by turn, handing work off, and building software. The Claude 101 course on Claude Academy teaches learners to tell these shapes apart and to recognize which one a task calls for. Cowork requires a paid plan (Pro, Max, Ultra, Team, or Enterprise).